A front-end developer at an accounting firm once shipped a report whose little icons turned into empty boxes on a client's viewer. Now he needs a marker for staked and pooled tokens that shows up wherever the report is opened.

The TRES Finance plugin for Claude Code handles this in its tres-asset-balance-validation skill, which checks TRES balances against DeBank. The skill instructs Claude to put a purple dot next to the asset name on every DeFi position row, so positions are instantly recognizable. The dot is an 8px CSS circle in `#a855f7`:

```html
<span style="display:inline-block;width:8px;height:8px;background:#a855f7;border-radius:50%;margin-right:6px;vertical-align:middle;"></span>
```

Emojis and inline SVGs are forbidden for this purpose, because they may not render in all viewers. Only pure CSS shapes are allowed.